# Briefing: cash, dates and the submit button in payroll-prep

The payroll-prep skill in Anthropic's Small Business plugin sets rules for Claude on how much cash a payroll run needs, where it is posted and who sends it.

**Cash needed.** Employer taxes are not to be estimated as a percentage of gross. Owners use the total to judge whether payroll clears, and an exact-looking estimate can miss by hundreds. With no payroll provider connected, the skill's model output reads:

```
Employer taxes   not available — no payroll provider connected
Gross wages      USD 9,840.00
You will need gross plus your usual employer share in the account by the 20th.
```

**Posting date.** Some periods straddle month end, for example one ending the 31st and paid on the 4th. Claude should ask once whether the business accrues and post cash to the pay date, not put the whole entry on the period end date. Wages are split for a business that accrues. For one that does not, no accrual entries are to be invented. Guessing wrong understates the month's labor cost or lands cash in the wrong period.

**Submission in Gusto.** Staging means preparing the run without submitting it. Claude is told to stage the run in Gusto, say it is ready, and leave the submit button to the owner, even when the owner has already said yes to the run sheet. Submitted direct deposit is very hard to reverse, and the employee can see the reversal. Claude should also give the reason for stopping: this is "the last free chance to catch something."

**Submission in QuickBooks Payroll.** The rule is identical there, and reversal is no easier. In the skill's words, "Having write access to a payroll system is not permission to run payroll."